An events company runs a planning agent on Managed Agents that drafts seating charts and vendor schedules. A separate feature, a one-shot invitation writer, calls the Messages API directly and already sends `speed: "fast"` with each request. The developer wants the agent's long schedules to come out just as quickly and looks for the same per-request setting.

Fast mode is switched on in a different place for each product. Managed Agents reads `speed: "fast"` from the agent's model object, so that is where the planning agent needs it. The Messages API takes `speed: "fast"` on the request itself, as the invitation writer already does.

Fast mode gives up to 2.5x higher output tokens per second at premium pricing, with the same model behind it. The agent's model must be one that supports it, such as Claude Opus 5.5.